Plumbers, electricians, roofers, handymen, painters, landscapers, movers and HVAC businesses all appear in the intended audience of one Claude marketplace plugin, and so do auto shops, spas, gyms, clinics and other local businesses. That plugin is Business Websites by Sitelas, whose listing presents it to these local businesses as a way to build and run their website from Claude.